Two resolutions have to be reconciled for clicks to land correctly in Anthropic's Browser Automation Demo (`browser-use-demo` in claude-quickstarts). One is 1456x819 pixels, the size at which the demo's README says Claude processes 16:9 screenshots; the models that README names as compatible are the Claude 4.5 Sonnet, Opus and Haiku models. The other is the actual viewport, fixed at 1920x1080. Coordinates are converted automatically from the smaller resolution to the larger one by the browser tool, and the code is in `browser_use_demo/tools/coordinate_scaling.py`.